When a customer's link to your Claude Platform OAuth app (beta) has ended, the user profile can show which side ended it and when. An unlink by your own back end or organization is recorded as `revoked_by_app_owner`. If someone holding the Admin or Billing role in the customer's organization did it, the value is `revoked_by_admin`. Those values are sample reasons, found for a `disconnected` profile in `last_revoked_reason.type`, while the time of the last connection's end is in `last_revoked_at`.